`client.beta.organization.claude_tag.bundles.targets.create(bundle_id, **params)` creates a target on a Claude Tag bundle. This beta method of the Anthropic Python SDK takes the bundle's ID as its first argument and places it in the request POST /v1/organizations/claude_tag/bundles/{bundle_id}/targets. Request parameters follow as keyword arguments. The method returns a `BetaClaudeTagBundleTarget`. In the snippet, `client` stands for an SDK client and `params` for a dictionary of those parameters.

```python
target = client.beta.organization.claude_tag.bundles.targets.create(
    bundle_id, **params
)
```